Logging a call, creating a follow-up task, updating an opportunity, or summarizing an account's history requires Claude to read and act on Salesforce data, and a Salesforce connector provides that. Deal-channel summaries and account-team threads are handled by a Slack connector, through which skills read and write them. These are the two connectors in Anthropic's Salesforce in Claude plugin. Sellers can begin after two steps: an admin connects Salesforce, and the seller signs in.